**We've never done an AI impact assessment. Does that leave the ai-governance-legal profile with no assessment format to record?**

No, it falls back to a baseline. The practice profile template of the ai-governance-legal plugin (Anthropic's claude-for-legal repository) has a section called "Impact assessment house style". It records what triggers an AI impact assessment, the format, the depth, who signs off, and a section-by-section template structure. That structure normally comes from the team's seed impact assessment, meaning a prior assessment shared during the cold-start interview. When none was provided, a baseline structure is used instead and carries the note "Baseline structure. Update after completing first assessment." The depth field can likewise read "to be established".